# Setting up monitoring for a project that uses Claude Managed Agents on AWS

These steps suit a Python project on Claude Platform on AWS (Anthropic's Claude API, accessed through an AWS account) that uses Claude Managed Agents alongside direct Messages API calls.

**1. List what AWS CloudTrail records unprompted.** Management events are logged by default. For Claude Managed Agents, only vault and webhook operations belong to this group. Workspace, external key, telemetry destination, compliance and rate limit increase request operations are also Management events.

**2. Decide about the remaining agent activity.** All other Claude Managed Agents operations are Data events. They appear only after you explicitly configure data event logging, and that configuration brings additional CloudTrail charges.

**3. Capture IDs from your Messages calls.** With the beta `AnthropicAWS` client, the `with_raw_response` form of `create` gives access to response headers:

```python
from anthropic import AnthropicAWS

client = AnthropicAWS()

response = client.messages.with_raw_response.create(
    model="claude-opus-5-6",
    max_tokens=1024,
    messages=[{"role": "user", "content": "Name three sorting algorithms."}],
)

aws_id = response.headers.get("x-amzn-requestid")
anthropic_id = response.headers.get("request-id")
print(aws_id, anthropic_id)

message = response.parse()
print(message.content)
```

Here `aws_id` holds the AWS request ID and `anthropic_id` holds the Anthropic request ID. The message itself becomes available through `response.parse()`, with its output in `message.content`.

**4. Choose a retention window.** Anthropic's recommendation is to log activity on a rolling basis covering no fewer than 30 days. That history is what you draw on to understand usage patterns and to investigate issues.